Anything touching the edge of a drawing's box gets cut off, so Claude is told to leave spare room around the end labels and marks of a number line or any other drawing on a printable lesson page. Two related instructions apply to the same pages: screen-only elements stay off them, and cut-outs appear at their true size. These rules are written into `k12-lesson-differentiation`, the skill in anthropics/k12-teacher-skills that adapts an existing lesson into tiered versions.